Luis wants his agent to have access to every skill his team has written. He put an asterisk in the list of skill names, and after upgrading the SDK he gets an error instead.

Version 0.3.221 of the Claude Agent SDK for TypeScript tightened validation of the `skills` option. Wildcard-form names are rejected with a clear error, and so are malformed names that contain delimiters or control characters. The way to enable every skill is the value `'all'`:

```ts
skills: 'all'
```

Luis replaces the wildcard with that value. If he later enables only selected skills by name, each name must be free of delimiters and control characters, so he cannot pack several names into one delimited string.